Work that depends on Remote Control, Claude in Chrome, computer use, or MCP events calls for a Claude Code session without Code Mode, because none of those four features can be used while it is on. The same goes for sending files through connectors' file transfers. Code Mode is an experimental option in which Claude makes its tool calls through JavaScript that Claude Code runs, and these exclusions are part of its limitations.